**Six mistaken beliefs about prompting Claude Opus 5.6**

*"A new model calls for new prompts."* Prompts that run on Claude Opus 5.5 should stay in place on Claude Opus 5.6, edited only where you observe a behavior that needs correcting. For prompts written for an earlier model, start with Anthropic's Claude Opus 5.5 prompting guidance.

*"The suggested prompts belong in Claude Code too."* Anthropic's Claude Opus 5.6 patterns target applications that call the Claude API directly. Claude Code assembles its own requests and prompts and doesn't need them added.

*"Prompt wording is the main way to adjust thinking."* That role belongs to effort, set with `output_config.effort` (`outputConfig.effort` in Java and PHP, `OutputConfig.Effort` in C# and Go). Its default, `medium`, is the recommended place to begin.

*"Progress updates are free."* Anthropic tested a system prompt addition asking a coding agent to state its plan first and give short updates. Claude Opus 5.6 then shared the plan first reliably, using about 10 percent more output tokens.

*"Every update is a `text` block."* The plan and most brief updates are. Once an update runs past a sentence or two, Claude Opus 5.6 sends it as a progress-update `thinking` block, which has no content by default.

*"Filling those blocks exposes the model's reasoning."* It doesn't. Send `thinking: {"type": "adaptive", "display": "updates"}` together with the `thinking-display-updates-2026-08-18` beta, and each progress-update block holds a summary of the update while the reasoning stays hidden. To display both kinds of update, show the `text` blocks and any `thinking` block containing text.